Rule R6 in the science reference of Anthropic's `k12-lesson-differentiation` skill sets a default for the quantities in a tiered lesson: numbers, data sets and material quantities should be identical across the below, at and above tiers. One exception exists. Claude may adjust them for the Below tier, but only if the investigative structure is fully preserved.